Partial results might be present in a canceled batch on Claude's Message Batches API. They belong to the requests that were processed before cancellation. To learn when the cancellation is finalized, poll `processing_status` until it is `ended`, using the same technique as for a batch that completes normally. In the Python SDK:

```python
import time

import anthropic

client = anthropic.Anthropic()

MESSAGE_BATCH_ID = "msgbatch_01HkcTjaV5uDC8jWR4ZsDV8d"

while True:
    message_batch = client.messages.batches.retrieve(MESSAGE_BATCH_ID)
    if message_batch.processing_status == "ended":
        break
    time.sleep(60)
```